**Can I edit the existing Secret to replace a leaked MCP tunnel connect token?**

*I manage the connect token for our Claude Enterprise MCP tunnel by hand on Helm. I figured I'd overwrite the value in place.*

When you store the token yourself, switch to a new Kubernetes Secret instead. The order is:

1. Record the old Secret's name from `tunnel.connectTokenSecret` in your values.
2. Create a new Secret holding the new connect token.
3. Set `tunnel.connectTokenSecret` to the new name.
4. Apply the change, then wait until no old pod is left and each new pod is Ready.
5. Check which Secret the pods read, and continue only if it is the new one alone.
6. Delete the old Secret you recorded, keeping the `mcp-tunnel` Secret.

Keeping the existing Secret is the path for installs where a secrets tool writes the token.